The probe-sdk skill in the partner-built Zoom plugin for Claude cites two official documentation sites and one reference sample for the Zoom Probe SDK, the SDK for preflight diagnostics on user devices and networks. The official docs are at https://developers.zoom.us/docs/probe-sdk/ and https://marketplacefront.zoom.us/sdk/probe/index.html. Its reference sample is the GitHub repository zoom/probesdk-web, found at https://github.com/zoom/probesdk-web.